**Q: When I type `/plan` in Claude Code, I get a sidebar showing the plan, with room for comments. My coworker doesn't see that. Why the difference, and how do I get regular plan mode back?**

The sidebar comes from `cc-plugin-plan`, a built-in mod (a plugin included with Claude Code that changes its interface or behavior). It takes over `/plan` and displays Claude's plan in a sidebar where you can comment on it. The mod is on only in some terminal sessions in fullscreen mode, so two people can get different results from the same command.

To use plan mode instead, run `/plugin` and disable `cc-plugin-plan`. Find it on the **Built-in** tab, or on the **Installed** tab if your version is older than v2.1.333.